Recording code is scattered over five files in a real-estate tour app built on the Zoom Video SDK for Web, and Sofia, the tech lead, wants it gathered in one place that tells the interface when something changes.

The cloud recording guide in the Zoom plugin (Anthropic's knowledge-work-plugins repository) offers an example class, `RecordingManager`. Its `init()` gets the recording client, reads the initial status and registers listeners:

```javascript
init() {
  this.recordingClient = this.client.getRecordingClient();
  this.currentStatus = this.recordingClient.getCloudRecordingStatus();
  this.setupEventListeners();
}
```

On the `recording-change` event, the class stores `payload.state` in `currentStatus` and calls the `onStatusChange` callback if one is set. When `individual-recording-change` arrives with the state 'Ask', meaning the host requests consent to individual recording, it calls `onConsentRequired` if that is set. Sofia supplies the callbacks as the guide does:

```javascript
const recordingManager = new RecordingManager(client);
recordingManager.init();

recordingManager.onStatusChange = (status) => {
  updateRecordingUI(status);
};
```